**When neither the left nor the right button will do**

Ines supports a surveying firm whose in-house map viewer drops a marker only when the button between the left and right ones is clicked. She is connecting Claude to that viewer and asks whether such a click can be expressed at all.

It can. The Claude Messages API's `computer` toolset includes `middle_click`, whose input type is `ComputerMiddleClickInput`. The tool clicks the middle mouse button at the specified (x, y) pixel coordinate. If `coordinate` is omitted, the click happens at the current cursor position.

Ines needs two paths in her code. With a `coordinate` in the `input`, the middle button is clicked at that pixel. Without one, it is clicked where the pointer already rests. The call arrives as a `ComputerMiddleClickToolUseBlock`, identified by `type: "tool_use"`, `name: "middle_click"` and `toolset_name: "computer"`.